Diego contributes to an open-source mapping library whose shared configuration lets Claude Code push commits without asking. He never wants that on his laptop, and he has been editing the project's file locally and remembering not to commit the change.

A deny rule in his own user settings replaces the workaround. In `~/.claude/settings.json` he adds:

```json
{
  "permissions": {
    "deny": ["Bash(git push *)"]
  }
}
```

Claude Code evaluates deny rules from any settings scope before allow rules, so this user-level deny blocks the project-level allow in the repository's `.claude/settings.json`.

The relationship is symmetric. If Diego's user settings allowed a permission and the project's settings denied it, the project's deny rule would block it. Between user and project scope, the deny wins whichever of the two files contains it.